A moving company's quote bot requests a truck availability check and a customs fee calculation. Availability returns first, but the customer sees nothing until the fees arrive much later.

Both are async tools on the Claude Messages API, answered first with `status: "running"` and later with the outcome. Claude can report on the finished call and then call `wait` for the other one. That makes the report text before a tool call, and some models can return such text as a `thinking` block that is empty at the default `thinking.display`.

An application that must show the report should give Claude a tool that sends the user a message. Anthropic's sample `send_to_user` tool isn't specific to one model. Declare the tool in `tools` on the first request, and have the system prompt direct such reports to it. Claude can still write text and then call `wait`, so some reports can go unseen.